"bash error: no command was provided." is the reply, flagged as an error, when a bash tool call arrives with a `command` that is absent, empty or not a string in Anthropic's orchestration mode example (Claude API, Python SDK, `claude-opus-5-6`). A call whose `restart` input is exactly `True` gets "Shell restarted." and no error, although the example keeps no persistent shell, which production agents should have. Valid commands are executed locally and unsandboxed. This routing lives in `handle_bash_block`.

```python
if block.input.get("restart") is True:
    return "Shell restarted.", False
command = block.input.get("command")
if not isinstance(command, str) or not command:
    return "bash error: no command was provided.", True
```